**Q: Zoom access tokens are JWTs, right? I was going to decode one to see when it runs out.**

No. According to the oauth skill in the partner-built Zoom plugin, part of Anthropic's knowledge-work-plugins repository, a Zoom OAuth access token is an opaque string and not a JWT (JSON Web Token). The skill's sample code takes the expiry from the `expires_in` value in the token response instead.

The skill gives the access token a lifetime of 1 hour, and that figure holds in all OAuth flows. Its purpose is to authenticate API requests, and you send it in this header:

```
Authorization: Bearer {access_token}
```